**Q: Claude is asking me for a code texted to a number I don't recognize. I never enabled anything like that. What's going on?**

That prompt comes from two-step verification by text message. If it's on and you didn't set it up, or the number isn't one you recognize, someone else may have access to your Claude account. Report it to the Support team: open any Claude Help Center page and use the message icon at the bottom right. Be aware that Support can't sign you in without a code in this case either.